# Worked example: testing a Claude Code mod that calls a model

The `grader` mod for Claude Code handles a `/grade` command by sending a sentence to a model and reporting whether the reply begins with `PASS`. Its hook lives in `grader/hooks/register.js`; the mod also needs a `plugin.json` and a `hooks.json`.

```javascript
export function register(on) {
  on('command.run', { command: 'grade' }, async ($, e) => {
    const reply = await $.model.complete({
      model: 'haiku',
      system: 'Grade the sentence. Start your reply with PASS or FAIL.',
      prompt: e.args,
    })
    const passed = reply.isAnswered && reply.text.startsWith('PASS')
    return { text: passed ? 'Passed' : 'Try again' }
  })
}
```

Under `claude plugin test`, no model, store, or tool is running, so something else must answer `$.model.complete`. That is a stub, a hook that responds in Claude Code's place. The test function's `on` argument registers it under the call's name minus `$.`, here `model.complete`, and the `$` argument fires the event:

```typescript
import { expect, test } from 'claude-code/testing'

test('a passing grade is reported', async ($, on) => {
  on('model.complete', () => ({
    value: {
      isAnswered: true,
      text: 'PASS\nNice sentence.',
      usage: { input_tokens: 10, output_tokens: 5, cache_read_input_tokens: 0, cache_creation_input_tokens: 0 },
    },
  }))

  const answer = await $.command.run({ command: 'grade', args: 'The cat sat on the mat.' })
  expect(answer.text).toBe('Passed')
})
```

The hook's `reply` is the object under `value`. Its `text` opens with `PASS`, so the hook returns `Passed`. For the other branch, write a second test whose stub returns `text` beginning with `FAIL`, and expect `Try again`.

Two mistakes are recognizable in a failed test's output, in the block headed `the engine reported:`. Leaving the stub out produces `no implementation for` followed by the call's name. Returning a bare value rather than the wrapper produces `returned neither { value } nor { deny }`, which fails the test.